Devon registered his department's Entra application on a Friday. On Monday, the first budget analyst who tried to link her work account to Claude Desktop was stopped by error `AADSTS50011`.

For the Microsoft 365 connector in Claude Desktop (Claude for Government), this sign-in error points to a redirect URI problem on the Microsoft Entra app registration. There are three possible causes: the URI is missing, it was entered with a different value, or it was added under the **Web** platform when it belongs under **Mobile and desktop applications**.

Devon does not have to guess which address is at fault, because the error message names the URI that Claude Desktop sent. He asks the analyst for the full message, compares that URI with the registration, and adds or corrects it under **Mobile and desktop applications**.